**Renaming a key config that workspaces already use**

When a workspace already references a CMEK external key config in the Claude API, the config can still be given a new human-friendly name, but its data residency setting and its KMS provider settings are frozen. One referencing workspace is enough to lock them. In terms of request fields, `display_name` remains editable at all times, while `geo` and `provider_config` do not. These rules belong to the Update External Key endpoint, `POST /v1/organizations/external_keys/{external_key_id}`.